# Before and after: moving the charge for a request to your customer

Suppose a Python service already tags its Claude API calls with a customer's user profile and pays for them itself:

```python
message = client.messages.create(
    model="claude-opus-5-6",
    max_tokens=1024,
    messages=[{"role": "user", "content": "Hello, Claude"}],
    user_profile_id="uprof_01HV9Z",
)
```

The client authenticates as the service's operator service account. The SDK turns `user_profile_id` into the `anthropic-user-profile-id` header, which makes the call count toward that profile's usage whichever party is charged.

The customer has now connected their Claude organization through Linked billing, a Claude Platform OAuth feature in beta. To send them the charge, the call keeps the credential and the profile, moves to `client.beta.messages.create`, and gains two arguments:

```python
client = anthropic.Anthropic()

message = client.beta.messages.create(
    model="claude-opus-5-6",
    max_tokens=1024,
    messages=[{"role": "user", "content": "Hello, Claude"}],
    betas=["user-profiles-billing-2026-10-01"],
    user_profile_id="uprof_01HV9Z",
    billing_policy={"type": "billing_policy", "bill_to": "user_profile"},
)

for block in message.content:
    if block.type == "text":
        print(block.text)
```

All three pieces are needed: the profile that holds the customer's connection, the `user-profiles-billing-2026-10-01` beta header, and the `billing_policy` body field.

The two forms can live side by side, because the payer is picked request by request. The exception is an organization that Anthropic has limited to billing customers, which has to bill the customer.

The change raises the stakes on one argument. If `user_profile_id` names a different linked customer's profile, Anthropic charges that other customer's organization and returns no error, so confirm the ID on every request. Trial runs are not free either: a test customer, meaning a second organization of your own, pays real money just as any customer does.